**Q: I'm designing my own MCP extension and wanted a method called `tasks/archive`. Any names I should stay away from?**

That one falls under a reserved prefix. SEP-2663, the Model Context Protocol Tasks Extension (created 2026-04-27), reserves four identifiers for itself:

- the `tasks/` method prefix, used by `tasks/get`, `tasks/update` and `tasks/cancel`
- the `notifications/tasks/` notification prefix
- the value `"task"` for `resultType`, the discriminator that indicates what kind of result a response carries
- the label `io.modelcontextprotocol/tasks`, which clients use to declare support for the extension

These reservations come from the SEP as accepted at Final status. The current MCP specification and its changelog hold the authoritative requirements.